Two to three months was once the time needed to take a new feature from idea to production on the FreshTrak food pantry platform. Anthropic's customer case study reports that the cycle has fallen to between 24 and 36 hours now that the platform's software team builds with Claude. The organization that achieved the reduction is FreshTrak's maker, the nonprofit Mid-Ohio Food Collective.